**The "k of N reps passed" format**

"k of N reps passed" is how a single case's result is recorded when an eval of a Claude-powered app runs each prompt more than once. N is the number of repetitions (reps) chosen for the prompt, and k is how many of them passed. It replaces the lone pass/fail verdict as soon as the rep count exceeds one. At four reps, for example, a case that succeeded in three runs is logged as "3 of 4 reps passed".